Expense compliance across the industry sits at around 70%, according to an Anthropic customer case study. That study describes AI-driven anomaly detection that reviews 100% of transactions and spots out-of-policy spend down to individual line items, and says it makes a 94% compliance rate possible. The 94% figure belongs to customers of Brex, the financial platform that builds on Claude in Amazon Bedrock.